**Self-hosted sandbox: three new pieces**

A self-hosted sandbox for Claude Managed Agents (beta) introduces three items that a cloud environment setup lacks. The first is a `self_hosted` environment. The second is an environment key, which you generate in the Claude Console. The third is a worker, a program you run that carries out the agent's bash and file tool calls. On Claude Platform on AWS and Claude Models on Google Cloud (Anthropic managed), the worker uses no environment key.